# Questions and Answers: External Keys Error Codes in the Claude API

**How many error codes do the Claude API External Keys endpoints define?**

There are four. `external_key_changed` is the only one with HTTP status 409. The other three return HTTP status 400: `external_key_in_workspace_policy`, `external_key_validation_failed` and `external_key_validation_timed_out`.

**What does the 409 error mean?**

`external_key_changed` reports that the external key changed while the request was validating it. The caller should send the request again.

**Why might an External Key be impossible to delete or reconfigure?**

The organization's Workspace Policy may list it as an allowed key. While the policy lists the key, it can't be deleted or reconfigured, and `external_key_in_workspace_policy` (HTTP 400) is the error code that describes this condition.

**What does an error's `details` object contain?**

It contains the `error_code` of that error. Each code has its own details type:

- `external_key_changed` uses `ExternalKeyChangedErrorDetails`.
- `external_key_in_workspace_policy` uses `ExternalKeyInWorkspacePolicyErrorDetails`.
- `external_key_validation_failed` uses `ExternalKeyValidationFailedErrorDetails`.
- `external_key_validation_timed_out` uses `ExternalKeyValidationTimedOutErrorDetails`.

**What does a details object look like?**

For the 409 error, the `ExternalKeyChangedErrorDetails` object holds this field:

```json
{ "error_code": "external_key_changed" }
```

The other three types follow the same pattern, each with its own code as the value of `error_code`.